**Does `nil?: true` work inside collection types?**

Anthropic Ruby SDK. I know `nil?: true` makes an `Anthropic::BaseModel` field accept `nil`. Can it go inside the brackets of an array type too? And hashes?

**Answer:** Yes to both. The `nil?: true` option works within `ArrayOf[...]` and within `HashOf[...]`. You write it after the type, inside the brackets:

```ruby
Anthropic::ArrayOf[String, nil?: true]
```

The same form works when the array holds a nested model, meaning another `Anthropic::BaseModel` subclass:

```ruby
class Passenger < Anthropic::BaseModel
  required :name, String
end

# inside another Anthropic::BaseModel subclass
required :passengers, Anthropic::ArrayOf[Passenger, nil?: true]
```

Pay attention to where the closing bracket falls. In `optional :preferred_airlines, Anthropic::ArrayOf[String], nil?: true`, the option sits outside the brackets, so it belongs to the `preferred_airlines` field declaration and lets that field be nil.